*So, long story: my agent on Claude Managed Agents works through a big refactor for ages, and I want to mark on my timeline the moments when its history got shrunk. What do I listen for?*

Listen for `agent.thread_context_compacted`. The platform emits it when the conversation history was summarized to fit context, so each occurrence is one marker on your timeline, and its `processed_at` timestamp tells you where to place it. The event also includes `pre_compaction_tokens`, which lets you see how much was squeezed, and that number makes a good label for the marker. You can receive the event by streaming `GET /v1/sessions/{id}/events/stream` or by polling `GET /v1/sessions/{id}/events`.